A network engineer tracing traffic in an agent deployment sees that the agent's containers never connect to the model provider directly; everything passes through an intermediary. She wants to know whether the connection is encrypted on both sides of that hop or only on one.

In the Kubernetes tier of the Claude Agent SDK hosting cookbook (anthropics/claude-cookbooks), that intermediary is the egress proxy, the one service besides DNS that the NetworkPolicy lets agent pods reach. The agent pod connects to the proxy over TLS on port 443. The proxy terminates that TLS connection, then re-encrypts the request and sends it to Anthropic's API at `api.anthropic.com`. Both legs are therefore encrypted. Since the proxy terminates TLS, it has its own certificate, and the cookbook lists `openssl` as a prerequisite for generating it.